**Self-check: three Ruby snippets for Claude Managed Agents**

Read each snippet, decide what needs attention, then compare with the answer. All calls belong to the beta namespace of the Anthropic Ruby SDK.

**Snippet 1.** The session has a file and a memory store attached as resources.

```ruby
listed = client.beta.sessions.resources.list(session.id)
listed.data.each { |entry| puts entry.id unless entry.type == "memory_store" }
```

*Answer.* The author remembered that memory store entries lack an `id` and tried to skip them, but the comparison uses a String. The type is compared as a Symbol, so the guard should read `unless entry.type == :memory_store`.

**Snippet 2.** `files` holds the listing of a session's files, and the goal is a copy on disk.

```ruby
content = client.beta.files.download(files.data[0].id)
```

*Answer.* The download call is right: it takes a file ID from the listing's `data`. Nothing has been saved yet, however. One more line reads the content and writes it out:

```ruby
File.binwrite("output.txt", content.read)
```

**Snippet 3.** An environment, the configured place where sessions run, is still used by two sessions that must keep working. The author wants to wind it down.

```ruby
client.beta.environments.delete(environment.id)
```

*Answer.* Deletion is allowed only when no session references the environment, so it does not fit this case. Archiving does fit, since it turns the environment read-only and lets the two existing sessions continue:

```ruby
client.beta.environments.archive(environment.id)
```